**How to log token usage from the TypeScript Agent SDK**

These steps build a log record from `Usage`, the TypeScript Agent SDK's token statistics type, which is `BetaUsage` from `@anthropic-ai/sdk`.

**1. Take output counts from the result message.** On streamed assistant messages, `output_tokens` and the `output_tokens_details` breakdown are `message_start` placeholders without real counts. Use the result message's `usage` instead.

**2. Handle nulls.** `input_tokens` and `output_tokens` are always numeric. The remaining fields are nullable: `cache_creation_input_tokens`, `cache_read_input_tokens`, `cache_creation`, `server_tool_use`, `service_tier`, `speed`, `inference_geo`, `iterations`, `output_tokens_details` and `fallback_credit`.

```typescript
function toRecord(u: Usage) {
  return {
    input: u.input_tokens,
    output: u.output_tokens,
    cacheRead: u.cache_read_input_tokens,
    write5m: u.cache_creation?.ephemeral_5m_input_tokens,
    write1h: u.cache_creation?.ephemeral_1h_input_tokens,
    thinking: u.output_tokens_details?.thinking_tokens,
  };
}
```

**3. Label the thinking figure as approximate.** `output_tokens_details` needs TypeScript SDK v0.3.228 or later. Its `thinking_tokens` value measures the model's raw reasoning, which may be longer than the thinking text returned in the response body. Because the API re-tokenizes that raw text to get the number, it can miss the exact generation count by a few tokens. A `0` on the result message is what appears when the model or provider supplies no breakdown.

**4. Treat `fallback_credit` separately.** The field arrived in `@anthropic-ai/sdk` 0.115.0, so check the installed version before referring to it. If your value is typed `NonNullableUsage`, the variant of `Usage` with nulls removed, the other null checks become unnecessary, but `fallback_credit` is the exception and can still be `null`.